A run reported as not finished by the pull request review crew in claude-quickstarts can trace back to the network path. When a gateway or proxy sitting between the crew and the API drops the check that auto mode relies on, Claude Code may refuse commands requiring that check. One remedy is configuring the gateway or proxy so the check gets through. The alternative is switching the crew's permission mode by setting `CREW_PERMISSION_MODE=dontAsk`.